**Blocked from starting another analysis before a board meeting**

It is the 20th of the month, and a finance director needs one more analysis of how the sales team uses Claude for a meeting on the 27th. The admin who tries to start it finds that new ones can't be created.

The organization has reached its monthly limit for smart reports, the Claude Enterprise feature that analyzes a team's Claude usage. The allowance is 10 reports per month at no charge, counting queued and in-progress reports but not failed ones. Once it is reached, no new reports can be created until the limit resets on the first day of the next calendar month. The smart reports page shows that date. Since the meeting falls before the reset, the way to get more reports in time is to contact the organization's account team.